The Agent Battle event server README, in anthropics/cwc-workshops, states that a single small instance comfortably handles a 100-participant event. It describes the load in three parts. Each bot holds one WebSocket to the server. Tool calls are small JSON messages, at about 1–10 per minute for each running agent. Browsers poll the cast view, the leaderboard page, every 2–10 seconds.